An LLM judge's explanation, the short account that a grading model gives for its decision in an eval, can name the kind of mistake an answer made. In Claude Academy's Meridian demo recorded in August 2026, a report said of a county permit renewal, "the team does not anticipate any issues with the renewal." Claude Haiku 4.5 listed the renewal as the top risk, and the explanation said it had converted an explicitly reassuring routine note into a risk where `null` was correct. The mistake came from the extraction prompt, which never said what to do when a report names no risk.